**The `data` field of a base64 PDF block (Python)**

`data` holds the encoded PDF inside a base64 `source` of a Claude Messages API `document` block. To fill it in Python, pass the raw bytes to `base64.standard_b64encode(...)` and call `.decode("utf-8")` on what comes back. Either a local file or a download can supply the bytes:

```python
import base64
import httpx2

# Local file, opened in binary mode
with open("document.pdf", "rb") as f:
    pdf_data = base64.standard_b64encode(f.read()).decode("utf-8")

# Or a download, where pdf_url is the PDF's address
pdf_data = base64.standard_b64encode(
    httpx2.get(pdf_url, follow_redirects=True).content
).decode("utf-8")
```